**Default effort in Claude Code 2.1.117**

Claude Code 2.1.117 raised the default effort level for Pro and Max subscribers using Opus 4.6 or Sonnet 4.6. Before this release the default was `medium`; the release set it to `high`. Effort is the level, adjusted with `/effort`, that tunes speed against intelligence. The entry in Anthropic's changelog names only those two plans and those two models.